**Text blocks, tool calls and tool results all differ by a character or two between my Claude API requests. What kind of bug touches everything at once?**

A lossy round trip through your own message model. In preserved thinking, where the history before a replayed thinking block has to be unchanged, this pattern is called `reserialized` (kind `blocks_modified`). The request-diff script `prefix_diff.py` shows it as many `changed at char N` lines spread over messages and block types.

Typical damage includes altered interior whitespace, different number formatting, coerced keys and trimmed text. Search your code for `from_dict`/`to_dict`, JSON re-encoding of the history, and `.strip()` called on content. Then persist the wire JSON and replay that, and never rebuild messages from domain objects.